Skipping the Amazon S3 bucket is allowed under one stated condition: AWS has confirmed that zero data retention is on for the model. That allowance is written for Claude Opus 5.6 on Amazon Bedrock, in the context of the Enterprise Frontier Safeguards (EFS) beta. A team that also wants to run a different model with no bucket can't reuse the Claude Opus 5.6 answer and needs to put the question to AWS first.